A veterinary clinic's appointment-reminder service was started from another team's template. The template attaches a workspace ID to every Claude API call, and the developer wonders whether she must keep that line now that her service has its own key.

The answer depends on the key's scope. Her Developer API key is scoped to one workspace, meaning it works only there. Requests made with such a key may omit the `anthropic-workspace-id` header entirely, so deleting the line is fine.

Keeping the header is allowed as well, under one rule: its value has to be the ID of the key's own workspace. The value inherited from the template points to the other team's workspace, which her key can't reach, and the API answers that with a 404 `not_found_error`. She either removes the header or replaces the value with her own workspace's ID.